**One customer qualifies, another doesn't**

Imagine two end customers (customers of your own product) signing up for a tool where they choose what Claude is used for, much as they would with general API access. The first is eligible for Enterprise Frontier Safeguards (EFS) when you first serve them with it, so EFS is open to them. The second isn't eligible, and you can serve that customer with standard data retention and human review instead. Zero data retention (ZDR), on certain models, works the same way with its own eligibility. This customer-by-customer requirement is the Claude Platform rule for promptable offerings.